**A paused agent that keeps working as a subagent**

Calls from an agent can still begin or complete after it reaches `paused` on a self-hosted Claude Managed Agents server, when the work happens inside a coordinator's session. That session isn't covered by the pause, and its sandbox may retain access. Listing the agent's own sessions won't reveal it. Find the coordinators whose sessions include the agent in `agent.multiagent`, spelled `Agent.Multiagent` in the Go and C# SDKs, and pause every one.